**Testing file access patterns in an Agent Skill**

Testing file access patterns is an authoring step for Agent Skills that verifies Claude can navigate the Skill's directory structure. The method is to use real requests. Claude reads `SKILL.md` and other bundled files from the filesystem on demand, so the test checks that it can get to the files a task needs. For a Skill with a `reference/finance.md` file of revenue metrics, a real question about revenue is a suitable request to try.